**Identifying MCP error codes `-32020`, `-32021` and `-32022`**

Three draft-era error codes were moved into the range reserved for the Model Context Protocol (MCP) specification (`-32020` to `-32099`) in the revision dated 2026-07-28. Code `-32022`, formerly `-32004`, means `UnsupportedProtocolVersion`. Code `-32021`, formerly `-32003`, means `MissingRequiredClientCapability`. Code `-32020`, formerly `-32001`, means `HeaderMismatch`. That last error had been described only in the transport text, and the revision gave it a schema entry named `HeaderMismatchError`.